**`created_by_user_id` query parameter (List API Keys, Claude API)**

`created_by_user_id` is an optional string query parameter on the Claude API's List API Keys endpoint, `GET /v1/organizations/api_keys`. It filters by the ID of the User who created the key. It is distinct from `principal_ids[]`, which filters by the user or service account that a key acts as, not by who created it.

```bash
curl "https://api.anthropic.com/v1/organizations/api_keys?created_by_user_id=user_01WxYzAbCdEfGhJkMnPqRsTu" \
    -H 'anthropic-version: 2026-10-21' \
    -H "Authorization: Bearer $ANTHROPIC_API_KEY"
```